An analyst at a logistics firm only wants to reread what the company's agent told her last Tuesday. The tool's developer, Farid, has been starting up the whole agent every time someone clicks an old conversation, just to show its text.

That step is not needed. In the Claude Agent SDK for Python (`claude-agent-sdk` v0.1.51 or later), `get_session_messages()` loads a stored conversation for display without spawning the agent. It reads the transcript file and returns the user and assistant turns in order.

```python
from claude_agent_sdk import get_session_messages

messages = get_session_messages(session_id, directory=PROJECT_DIR)
for m in messages:
    print(m.type, m.uuid, m.message.get("content", []))
```

Each item is a `SessionMessage` with a `type` of `"user"` or `"assistant"`, a `uuid`, and a `message` dict shaped like the Anthropic Messages API, with `role` and `content`. For long sessions Farid can pass `limit` and `offset`, which count from the oldest message.